**Version requirements for `sshClientPath`**

The `sshClientPath` key in Claude Desktop on 3P gives the absolute path of the `ssh` program used for SSH sessions in Code, and that program has to be OpenSSH 7.6 or newer. On Windows the file must be an `.exe`, and Windows normally needs Microsoft OpenSSH 9.4 or newer. When that Windows version is absent, the app's built-in SSH library makes the connection, provided that `sshTransport`, the key that selects the SSH connection engine, is unset or has the value `auto`.